**Q: I administer a Claude Enterprise organization. What has to be in place before skills can go out to an entire group?**

Two admin actions come first. The Claude changelog says that Claude Enterprise organizations can share skills with a whole group once an admin has done both of the following:

1. Turned on group sharing for skills.
2. Allowed sharing with that particular group.

Both conditions apply. Turning on group sharing for skills is not enough by itself, because the admin also has to allow sharing with the group in question. After those two steps, skills can be shared with that whole group. The changelog lists this capability for Claude Enterprise organizations.